# Decision guide: a Microsoft Foundry key in Claude Code's managed settings

Use this guide when a computer's Claude Code managed settings set a Foundry key, meaning `ANTHROPIC_FOUNDRY_API_KEY` or `ANTHROPIC_FOUNDRY_AUTH_TOKEN`, and you run those settings beside the Enterprise Admin Console. Look at which address variables sit next to the key.

**Are both `ANTHROPIC_FOUNDRY_RESOURCE` and `ANTHROPIC_FOUNDRY_BASE_URL` set?** Foundry requests fail with both present. Keep one.

**Is neither set?** Add `ANTHROPIC_FOUNDRY_RESOURCE` beside the key. Without it, once the computer has `forceLoginOrgUUID` or `allowedAdminConsoleOrgUUIDs`, Claude Code refuses every request to a Foundry resource outside Claude Desktop's sessions. The refusal starts even before anyone signs in.

**Is only `ANTHROPIC_FOUNDRY_RESOURCE` set?** Check its value. When the console's provider is Microsoft Foundry, the variable must name the resource on the **Connection** page. With a different resource, Claude Code refuses each Foundry request after a sign-in.

**Is only `ANTHROPIC_FOUNDRY_BASE_URL` set, with Microsoft Foundry as the console's provider?** A sign-in overrides that base URL, and Claude Code then refuses each Foundry request. You have two ways out:

- If you don't need the address, replace the variable with the resource from the **Connection** page:

```json
{
  "env": {
    "ANTHROPIC_FOUNDRY_API_KEY": "<key>",
    "ANTHROPIC_FOUNDRY_RESOURCE": "<resource on the Connection page>"
  }
}
```

- If you want to keep the address, leave `ANTHROPIC_FOUNDRY_BASE_URL` in the managed settings and enter the same address in **Azure AI Foundry base URL** on the **Connection** page.

Don't set custom request headers in the managed settings or on the **Connection** page.